The stop reason `max_tokens` deserves attention when fine-grained tool streaming (unbuffered delivery of tool input, enabled with `eager_input_streaming`) is in use on the Claude API. A response that ends this way can cut a tool parameter off midway, so the accumulated input is incomplete. Check the stop reason, then decide whether to retry the request with a higher `max_tokens` or repair the partial input.